**Troubleshooting: errors when forcing a tool call in the Claude API**

*Symptom:* a Messages API request fails after you set `tool_choice` to type `tool` or `any`.

*Background:* those two types turn on forced tool use, which makes Claude call a tool even when it could answer directly. With `tool` you name the tool, and with `any` Claude picks one. In the Java and PHP SDKs the parameter is spelled `toolChoice`, and in the C# and Go SDKs it is `ToolChoice`.

**Cause 1: the model rejects forced tool use.** These models return a 400 error for both types:

- Claude Fable 5.2 and Claude Fable 5.1
- Claude Mythos 5.2 and Claude Mythos 5.1
- Claude Opus 5.6 and Claude Opus 5.5
- Claude Sonnet 5.6 and Claude Sonnet 5.5

Changing the thinking settings does not help, because the error occurs regardless of them. Use an alternative: keep `tool_choice` at `auto`, which works on every model, and ask for the tool in a `user` message. Claude might still answer without calling it, so check the response for a `tool_use` block. Other models, Claude Opus 5 among them, accept forced tool use.

**Cause 2: manual extended thinking is on.** If the model is not in the list above, look for `thinking: {type: "enabled"}` in the request. That setting is manual extended thinking, and combining it with a forced `tool_choice` returns an error. Adaptive thinking is compatible with forced tool use on these models.

**Not an error: the explanation is missing.** On a model that accepts forcing, such as Claude Opus 5, a forced response opens with the `tool_use` block. It has no introductory text, even if you requested some, and no `thinking` block.